**`tool_result` blocks and untrusted files under preserved thinking**

A `tool_result` block is the only place to send Claude a file that your user wouldn't expect Claude to trust. A related rule covers cleanup under preserved thinking, the Claude Platform feature that decides which earlier thinking blocks a model such as Claude Opus 5.5 or Claude Sonnet 5.6 can use. If you remove secrets, personal data, or injected text from the conversation history, also remove every thinking block that comes after the first place that content appears. Claude continues the conversation without the removed reasoning.